Hye-jin coordinates volunteers for a food bank and built a shift-signup app in Cursor. She is happy to let an AI agent handle the work of getting it online, but one thing worries her: what if the agent removes something that she still needs, such as the database of shifts?

The CMO Studio plugin, listed in the Claude marketplace, describes a division of labor that speaks to her worry. Its listing states: "The agent does the work over MCP, you approve the deletes." MCP is the protocol through which the agent talks to the service. So, by the listing's account, the agent carries out the work of putting the app online, while deletions are Hye-jin's to approve. The plugin covers hosting, Postgres databases, file storage and transactional email, and the listing says it works from Claude Code, Cursor or any AI agent.